Lower cost and lower quality appeared together at all three effort levels in one version-to-version comparison on 44 fully graded research tasks. Per-task cost went from $3.85 to $1.50 USD at `low`, from $4.77 to $2.20 USD at `medium`, and from $6.10 to $4.86 USD at `high`. Scores moved by -5.8 points (95% interval -8.0 to -3.5), -7.0 (-9.3 to -4.8), and -4.7 (-6.4 to -3.1), each interval excluding zero. The older model was Claude Fable 5.1 and the newer was pre-release Claude Fable 5.2, measured by Anthropic on DeepResearch Bench II.